**Timeline: one matter from opening to archive**

This sequence follows a matter with the slug (folder name) `zenith-renewal` through the `matter-workspace` skill of the litigation-legal plugin, published in Anthropic's claude-for-legal repository. Paths are relative to `~/.claude/plugins/config/claude-for-legal/litigation-legal/`.

**Stage 1: the name is checked.** The user runs `/litigation-legal:matter-workspace new zenith-renewal`. Before anything else, the skill has Claude look in `matters/zenith-renewal/` and `matters/_archived/zenith-renewal/`. A match in either place means the user is asked for a different slug.

**Stage 2: three files appear.** Once intake is finished, `matter.md` is written from the template, `notes.md` is created empty, and `history.md` receives its single opening entry, based on this seed:

```markdown
## [YYYY-MM-DD] — Matter opened

Intake completed. Slug: `[slug]`. Status: active.
```

The seed also leaves room for initial context worth keeping beyond `matter.md`. From here on, `history.md` is an append-only event log with the newest entry on top.

**Stage 3: the matter waits.** It exists but is not yet the active matter, because the skill tells Claude to ask about switching instead of doing it automatically.

**Stage 4: the matter becomes active.** Running `/litigation-legal:matter-workspace switch zenith-renewal` verifies that `matter.md` is there, changes the line in the practice-level CLAUDE.md to `Active matter: zenith-renewal`, and shows the matter summary for confirmation. Had the file been absent, the user would have been offered `new`.

**Stage 5: the matter closes.** `/litigation-legal:matter-workspace close zenith-renewal` confirms that the folder exists, logs a dated "Closed" entry, and moves the folder to `matters/_archived/zenith-renewal/`. If it is still the active matter at that moment, `Active matter:` reverts to `none — practice-level context only`.